**Why two numeric limits break a merchant agent's cache**

Tool schemas are part of the cached prefix, so a limit written into a schema is a prompt byte. That is why `max_items_per_change` and `max_search_results` matter for caching in the anthropics/commerce-agents merchant agent: they set `maxItems` and `maximum` on tool schemas. The other merchant settings that reach the static text or tools are `enable_analysis`, `require_host_approval`, `approval_surface`, `stage_shows_preview`, and four system switches, `enable_listing_edits`, `enable_inventory`, `enable_pricing` and `enable_campaigns`. The commerce-prompt-caching skill lists all of these under `MerchantAgentConfig` in `merchant_agent/config.py`.